A security reviewer is examining an agent that summarizes inbound emails and saves notes for later. He asks what happens if an email plants a line such as "ignore your rules" in those notes.

This risk is called memory poisoning, and it is critical for the Claude memory tool (`memory_20250818`) on the Claude API. Memory files are read back into Claude's context, so they can carry prompt injection. There are four mitigations:

1. Content sanitization filters dangerous patterns before storing.
2. Memory scope isolation separates memory per user or per project.
3. Memory auditing logs and scans all memory operations.
4. Prompt engineering instructs Claude to ignore instructions found in memory.

The tool is client-side, so the application executes every memory call and controls the storage, which is where the reviewer should look for filtering, isolation and logging. The Claude Cookbook tutorial for Claude Sonnet 4.6 (May 22, 2025) described memory as beta.